**No notifications after tagging @Claude on a long task**

Minutes can pass without a Slack notification after you hand @Claude a lengthy job, and the usual explanation is that Claude is still working. Progress is recorded by editing a single message rather than posting new ones, and edits do not trigger notifications in Slack. Opening the thread and comparing which items are now ticked shows whether things are moving. That continually edited message is the checklist, the live task list that Claude Tag sends first for longer tasks.